**We're cleaning up old Claude Managed Agents sessions. My plan was to archive them now and unarchive any we need later, treating archive as the undoable option. Sound right?**

That plan won't work, because archiving a session is not reversible. An archived session becomes read-only and stays that way.

Deleting goes further. It permanently removes the session itself, its event history, its container (the isolated compute instance where the agent's tools execute) and its checkpoints.

So neither operation can be undone. Archive a session when you're finished working in it but still want it available read-only, and delete it when the session and its associated data should be gone. With the `ant` CLI, where `$SID` holds the session ID:

```sh
ant beta:sessions archive --session-id "$SID"
ant beta:sessions delete --session-id "$SID"
```